**Troubleshooting Claude vision results**

Troubleshooting Claude vision follows three steps when an interpretation from a model such as Claude Opus 5.6 seems incorrect:

1. Ensure that the image is clear, high-quality, and correctly oriented.
2. Try prompt engineering techniques to improve the results.
3. If the issue persists, flag the output in claude.ai with thumbs up/down, or contact the support team at https://support.claude.com/.

The order puts the input image first, the prompt second, and reporting last.